From first idea to retirement, a Skill for Claude passes through a set order of work. The organization plans which workflows suit a Skill, then has one created and reviewed. Testing is third and deployment fourth. Once the Skill is live it is monitored, and finally it is either iterated on or deprecated. These six steps make up lifecycle management for Agent Skills at enterprise scale.